**Claude's behavior at the simulator limit**

The simulator limit in Claude Code Desktop on macOS is about one running iOS simulator per 8 GB of Mac memory, and it applies to the iOS Simulator pane (public beta) when other sessions are using every running simulator. At the limit, Claude still boots a shut-down simulator that you named, or one whose device model or iOS version the task needs. In any other case, if no simulator comes free while Claude does other work, it asks you before booting another. Asking at the limit requires Claude Desktop v18.35363.0 or later.